**Q: The eval is ready and I'm itching to run my first faster candidate on our Claude API workload. Anything that has to happen beforehand?**

Four things come before any candidate is compared in a measured latency search. First, agree the plan: which levers (possible latency changes) are in, which are out and why, the budget, and the cost limit. Second, run the baseline, meaning your current setup with no candidate alongside it. Third, write down five decision rules, so that no rule gets picked after you have seen the result it judges. Fourth, price the plan, holding back the cost of the final re-run. That reserve matters because the search ends by re-running the two chosen results in a fresh pass, and those are the numbers that get reported.